# How to Subscribe to and Unsubscribe from Zoom Apps SDK Events

The partner-built Zoom plugin in the anthropics/knowledge-work-plugins GitHub repository is a Claude plugin for planning, building and debugging Zoom integrations. Its zoom-apps-sdk skill includes an events reference that explains how an app responds to meeting, user and app state changes. These steps follow that reference.

**Step 1: Import and configure.** Bring in `zoomSdk` from `@zoom/appssdk` and await `zoomSdk.config()`. Each event the app intends to use has to be named in the `capabilities` array. In the code, `...` stands for further entries.

```javascript
import zoomSdk from '@zoom/appssdk';

await zoomSdk.config({
  capabilities: ['onMeeting', 'onParticipantChange', 'onAuthorized', ...],
  version: '0.16'
});
```

**Step 2: Register the listener.** Listeners go in only after `zoomSdk.config()` has succeeded, a rule the reference marks as important. Assign the handler function to a variable if it will be removed later. This example listens for `onMeeting`, which reports meeting lifecycle changes such as a start or an end. The event object's `action` field holds a value such as `'started'` or `'ended'`, and the reference leaves that list of values open.

```javascript
const handler = (event) => {
  // event: { action: 'started' | 'ended' | ... }
};
zoomSdk.addEventListener('onMeeting', handler);
```

**Step 3: Remove the listener.** To stop listening, call `removeEventListener` with the event name and the very function that was registered in step 2.

```javascript
zoomSdk.removeEventListener('onMeeting', handler);
```